Timing is the problem for a farm-sensor dashboard company. Its Claude Haiku 4.5 coding agent should ask a stronger model for a plan, but asking before opening any file leaves little to review, and asking after rewriting three modules is too late.

The beta advisor tool (`advisor_20260301`) lets Haiku, the executor, consult an advisor model. Anthropic's alternative system prompt for Haiku on predominantly coding or write-task workloads sets the order:

```text
Call advisor BEFORE substantive work -- before writing, before committing to an interpretation, before building on an assumption. If the task requires orientation first (finding files, fetching a source, seeing what's there), do that, then call advisor. Orientation is not substantive work. Writing, editing, and declaring an answer are.
```

The agent therefore locates the files, consults, and then edits. The same prompt adds calls when the executor is stuck (errors recurring, an approach not converging, results that don't fit) and when it considers a change of approach.